**How do I turn off Claude's access to Motherboard?**

Open Motherboard and go to Settings > Connected agents. That is where you disconnect the Motherboard connector for Claude, and you can do it at any time. The menu path is in Motherboard, the service knowledge platform for field service teams, and it applies to the connection you made by entering your company's workspace name and signing in with your Motherboard account. While it is connected, the connector lets Claude read service tickets, equipment records, SOPs and service manuals on a read-only basis under your own account and role.